**"Couldn't finish loading" during Claude Code sign-in**

This message can appear while signing in to Claude Code with a claude.ai account if a proxy blocks the scripts for the browser page that authorizes Claude Code. Those scripts come from `assets-proxy.anthropic.com`, so add it to the allowlist. The rest of the browser flow starts on a `claude.com` page, which redirects to `claude.ai` for authentication, and both need to be reachable. Pre-approved WebFetch documentation lookups from the CLI are a second use of `claude.com`.